Somewhere among dozens of conversations, Lucia, a freelance product designer, had a pricing mock-up that Claude made for her. She couldn't remember whether it came from a chat, a coding session or a Cowork task, so she kept a notes file of where things lived.

Claude Desktop v1.13576.0 (2026-06-16) added a unified Artifacts view that lists chat, Code, and Cowork artifacts in one searchable place. Lucia can search there, narrow the list by source with the "Filter by" control, or start another from the "New artifact" menu.

The release also updated the in-session artifact panel in Code. Inside a session, she can switch between its published artifacts from the title dropdown, see when an artifact was last updated, and copy a share link. The overflow menu lets her open, share, or delete the artifact.